**Registry path and values for the Claude Desktop HIPAA sample policy on Windows?**

Write string values under `HKLM\SOFTWARE\Policies\Claude`. This is Anthropic's sample Claude Desktop policy for Cowork (local mode) under the HIPAA configuration on Claude Enterprise, delivered by your device management tool:

```reg
Windows Registry Editor Version 5.00

[HKEY_LOCAL_MACHINE\SOFTWARE\Policies\Claude]
"forceLoginOrgUUID"="xxxxxxxx-xxxx-xxxx-xxxx-xxxxxxxxxxxx"
"isLocalDevMcpEnabled"="false"
"isDesktopExtensionEnabled"="false"
"otlpContentCapture"="[]"
```

All four are strings, including `false` and `[]`. Put your real organization ID in `forceLoginOrgUUID`, because nobody can use the app on a computer where Claude Desktop can't read that value as an organization ID. Don't leave `otlpContentCapture` empty, since Claude Desktop treats an empty string as if the key weren't set. Your organization still has to confirm that this starting point meets its environment's needs.